As soon as a session is created, a Managed Agents deployment can have an event sent to it, chosen from `system.message`, `user.message` or `user.define_outcome`. The beta Deployments API of the Claude API calls this an initial event. Its params type is `BetaManagedAgentsDeploymentInitialEventParams`, shown below, and the event type itself is `BetaManagedAgentsDeploymentInitialEvent`.

```text
BetaManagedAgentsDeploymentInitialEventParams = BetaManagedAgentsUserMessageEventParams or BetaManagedAgentsUserDefineOutcomeEventParams or BetaManagedAgentsSystemMessageEventParams
```